Turning a Zoom Video SDK Bitmap frame into something WPF can show is done, in the Zoom plugin's Windows guide (Anthropic's knowledge-work-plugins GitHub repository), through an in-memory PNG. The Bitmap is written as PNG to a `MemoryStream` named `memory`, whose `Position` goes back to 0 before a `BitmapImage` reads it and is frozen:

```csharp
var bitmapImage = new BitmapImage();
bitmapImage.BeginInit();
bitmapImage.StreamSource = memory;
bitmapImage.CacheOption = BitmapCacheOption.OnLoad;
bitmapImage.EndInit();
bitmapImage.Freeze();  // Make thread-safe for WPF
```

A null input simply yields null. The method is `ConvertBitmapToBitmapSource`, located in `ZoomSDKInterop.cs`.